**Every `cache_control` marker I set uses a 1-hour TTL, yet my Claude API usage shows 5-minute cache writes. Is that a bug?**

It's expected if the request used a server tool such as web search, web fetch or code execution. When a request contains at least one `cache_control` marker, the Claude API automatically adds a prompt caching breakpoint on the server tool result before the next iteration of the agentic loop.

That automatic breakpoint always uses the default 5-minute TTL (time to live), and it does not inherit the TTL from your own markers. Its writes are reported in the response `usage` under `cache_creation.ephemeral_5m_input_tokens`, which explains a nonzero value there alongside your 1-hour markers.